**Troubleshooting: a Claude Enterprise member cannot use a connector**

A connector lets Claude reach another application, such as a wiki or ticket tracker. Match the symptom to find what is blocking it.

*Nobody in the organization sees the connector.* The organization gate is closed, which means the connector has not been made available to the organization. A member's role makes no difference here. An Owner or Primary Owner has to open this gate.

*Colleagues in other groups have the connector, but this member's group does not.* The role gate is closed for that group. An Owner or Primary Owner decides whether the group's role includes the connector.

*The connector is granted to the group, yet this member cannot use it.* The member gate is closed: the member has not connected their own account and so has not authorized Claude to act as them. By default the fix is in the member's hands, since an admin cannot connect the account for them.

*Many members never finish connecting.* Consider Enterprise-managed authorization (EMA), which provisions access centrally through the organization's identity provider (IdP). After a connector is enabled, everyone in scope receives it automatically at first login, with permissions taken from their existing IdP groups and roles. Check first that the connector's provider has built EMA support. Connectors without it still depend on each member connecting.

*The connector works, but Claude cannot open one particular file, channel or record.* Check whether the member can open it in the connected service. Claude inherits the member's own permissions there, so anything the member cannot access stays out of Claude's reach through the connector as well.